# Product decision record: no "view recap" button built on compaction summaries

**Proposal.** Our storefront assistant runs on Claude Sonnet 5.6, and its system prompt contains a lowest acceptable price that it is told not to disclose. We already use on-demand compaction, the Claude API beta (`compact-2026-09-04`) that returns a readable summary in a signed `compaction` block. The proposal was to show that text to shoppers as a recap.

**Decision.** Rejected. Summaries stay internal.

**Reasons**

- The default summarization prompt on Claude Sonnet 5.6 and Claude Opus 5.6 directs Claude to omit values that the system prompt or system messages say not to reveal, to retain the rule guarding each value, and permits anything the user shared. Even so, a confidential value can land in a summary, so summaries are not for end users.
- The summarizer sees the full conversation, including earlier thinking, whether or not we customize its prompt.
- A summary is not guaranteed. The call may stop with `"end_turn"` (no text returned) or `"refusal"` (declined under the usual safeguards, with the policy category in `stop_details`). In both cases we continue without one.

**Follow-up work.** We plan to supply our own prompt through `{"type": "summarize", "instructions": "..."}`. That string can run to 16,384 characters, and any non-blank value fully replaces the default rather than extending it. Leaving the field out keeps the default. Our version must therefore restate the three directions about protected values, list what the summary has to retain, such as cart contents and the shopper's open question, and tell the model not to call tools.